**Q: One of our engineers left last week and I already pulled her seat from our Claude Enterprise org. That clears her Claude Code history off the laptop too, right?**

No. Taking away a developer's seat, or removing the account entirely, deletes nothing on that person's computer. Claude Code's local sessions, run in the terminal or in the Code tab of Claude Desktop, keep their data on the machine, for example transcripts in `~/.claude/projects/` and prompt history in `~/.claude/history.jsonl`. Those files remain after offboarding. The retention sweep, Claude Code's automatic cleanup of old data, won't help on an idle laptop either, because it runs only when someone starts Claude Code. To get rid of all of it, you can wipe the laptop with your device management tool.